Step 6 of Task 5 in Anthropic's initiating-coverage skill is "Assemble DOCX Report", and it marks as critical that the output be an actual DOCX file, not markdown. Its first stage, Phase A, has four actions: create the DOCX document, set up professional styling (fonts, headers, footers), create Page 1 for the Investment Summary, and add a Table of Contents placeholder. The Investment Summary text itself is written last, once all analysis is complete.